# Vocabulary of EFS customer-owned storage on Amazon S3

These terms come up when connecting your own bucket to Enterprise Frontier Safeguards (EFS), a beta offering.

**Customer-owned storage.** An arrangement that keeps a workspace's Sealed Safety Data in a bucket in your own cloud account.

**External Storage / storage destination.** The record of your bucket, as opposed to the bucket itself. The Admin API uses the first name and the Claude Console uses the second.

**Test setup.** The button in the Console's **Connect storage** dialog that has Anthropic check the bucket, its key, and the roles for Sealed Safety Data before a workspace uses them.

**Activate.** The Admin API request that performs that check. It carries no body, and the checks run while the request is in progress:

```python
client = anthropic.Anthropic()

storage = client.beta.organization.external_storage.activate(
    "estrg_01SDCCSbTxrXDpWc1phhtcfK"
)

print(f"status: {storage.status.type}")
```

In this Python example, the printed value is the resulting status. A refused AWS account ID, bucket name, or region produces a 400 error that lacks `error.details.error_code`; follow its `message`.

**Attach.** Telling Anthropic to store a given workspace's Sealed Safety Data in your bucket. Each workspace that should use the bucket needs its own attach.

**Sealed Safety Data storage.** The Console setting under the **Enterprise Frontier Safeguards** card on a workspace's **Data retention** page. Its API counterpart is `inference_data_privacy.safeguards_storage`.

**Safety Case and Transcript storage.** A second, separate Console setting. On Claude Platform on AWS, your bucket goes under both settings. On Claude Platform this one is optional, and your bucket can be selected if it can receive Transcripts and Safety Cases. Leaving it without a bucket there means that your team gets Safety Cases only if the organization has access to the Safety Cases API.